**What a long batch request does at the server timeout**

Two outcomes are possible when a request in the Claude Message Batches API, with the Resumable Messages beta (`resumption-2026-10-08`) enabled, hits the default server timeout. It might go on running, or it might pause. A pause here needs no special handling, and the usual step applies: return the resumption token in a new batch. Developers can't choose a different timeout for these requests, because batch requests aren't allowed to set `server_timeout_minutes`.